Lena's Rust app lets architects ask Claude about building plans through an MCP (Model Context Protocol) server. One tool on that server produces a picture of a floor plan, and she has been making it return a text description because her app handled only text.

Version 0.3.0 of the Anthropic SDK for Rust, released on 2026-12-18, added images in MCP tool results. To use them, Lena sends the beta header value `mcp-client-2026-11-21` in place of earlier MCP beta headers.

There is a change to handle in her own code. In the beta types, the items of `mcp_tool_result` content became text or image blocks. Her current loop assumes that every item is text, and code like that needs to check each item's type before using it. She adds one branch for text blocks and another for image blocks.